**Design note: a timeline of one Smart Reports delegate**

*Goal.* Build a view of what a delegate can do and has done, using the Compliance API activity feed (`GET /v1/compliance/activities`). A delegate is a member whom the organization allows to run Smart Reports on a limited scope. A Smart Report analyzes the organization's usage in aggregate over a date range, with optional scoping to one or more directory groups, a directory attribute's values, or product surfaces.

*Scope changes.* The `claude_insights_resource_access_updated` activity marks each change to the delegated scope, that is, the directory groups or the values of one directory attribute that the member may run reports on. The timeline must allow for two origins. An organization admin may have set or revoked the scope. Smart Reports itself, acting as a system actor, may have revoked it because the member left the organization, so the actor is not always a person.

*Runs.* Each `claude_insights_report_triggered` activity has a required `report_id` such as "insr_01HX...". Admins trigger reports too, so the type alone does not show that a delegate was involved. We use `report_id` as the key that joins later events to a run.

*Sharing.* An admin or the delegate who ran a report can change who it is shared with, which produces `claude_insights_report_sharing_updated`. We display two optional lists per event: `added_account_ids` for members this change granted access, and `removed_account_ids` for members whose access it removed. Entries look like "user_01HX...".

*Restores.* A `claude_insights_report_unarchived` activity means that the archived report named by `report_id` returned to the organization's default report list. Either an organization admin or the delegate who ran that report performed the restore, and the `actor` field identifies who acted.